**Frontmatter and progressive disclosure in Claude skills**

A Claude skill's SKILL.md file begins with YAML frontmatter, a short block of fields enclosed by `---` lines. Anthropic's "The Complete Guide to Building Skills for Claude" describes this block as the most important part of a skill, since Claude uses it to decide whether to load the skill. Only `name` and `description` are required. The name is written in kebab-case, carries no spaces or capitals, and should be the same as the folder's name.

The frontmatter is the first level of progressive disclosure, the approach in which only part of a skill is placed in context at first. Anthropic's engineering blog explains: "This metadata...provides just enough information for Claude to know when each skill should be used without loading all of it into context."

That role shapes the rules for `description`. It must say both what the skill does and when to use it, the latter being its trigger conditions. It must stay under 1024 characters and contain no XML tags (< or >). Authors should include specific tasks users might say and mention file types where relevant. The recommended structure is:

```
[What it does] + [When to use it] + [Key capabilities]
```

The guide marks `Helps with projects.` as too vague, and it faults `Creates sophisticated multi-page documentation systems.` for missing triggers.

Placement also explains two security restrictions. Frontmatter appears in Claude's system prompt, where malicious content could inject instructions. The guide therefore forbids XML angle brackets (< >) in frontmatter, along with skill names that contain "claude" or "anthropic", which are reserved.